# Configuration review: widening network access for a Claude Tag channel

An admin wants Claude Tag, which is Claude working in Slack, to fetch public pages from many sites for a research channel. The proposed plan has four lines, each followed by the reviewer's comment.

**"The default environment should already reach the open web."** It does not. Claude Tag's environment layer begins at the Trusted access network level, which covers a documented set of package registries and developer hosts.

**"Claude Tag quoted one of the sites yesterday, so that site is reachable."** The quote is no proof. Web search runs on Anthropic's servers, outside the connection, domain and environment layers, which is how Claude Tag can quote a page it can't open.

**"I'll create a Full access environment at claude.ai/code and select it."** Please change this step. An environment made at claude.ai/code belongs to your individual account and never shows up in the picker. Instead:

1. Open the Cloud environments page in Organization settings.
2. Create an organization-shared environment with a more permissive level than Trusted access. Full access allows any domain.
3. Pin the environment on the scope, here the research channel.

**"For the one service that needs a login, the sandbox will have to hold the key."** It won't. Each channel task runs in its own isolated sandbox, one per thread, with no keys in it. In an Anthropic-hosted environment, the request crosses the network boundary, called Agent Proxy, which checks it against your rules and attaches the matching credential there. The key is handed to neither the model nor the sandbox. Set the service up as a connection in an access bundle.